**Briefing: production quality review of the Zoom Video SDK Windows samples**

*Subject.* The partner-built Zoom plugin in Anthropic's knowledge-work-plugins GitHub repository contains a UI Integration Guide for Zoom Video SDK Windows. The guide includes its own assessment of four samples against production standards.

*Overall result.* Every sample received a quality rating of Good, and each was marked production ready on the condition that fixes are applied.

| Sample | Quality | Issues | Production ready |
|---|---|---|---|
| Win32 | Good | 4 minor | Yes (with fixes) |
| C++/CLI Wrapper | Good | 4 minor | Yes (with fixes) |
| WinForms | Good | 3 minor | Yes (with fixes) |
| WPF | Good | 4 minor | Yes (with fixes) |

WinForms had the fewest issues, and the total across the four samples was 15.

*What passed in the Win32 sample.* ZoomVideoSDK.Win32 is the native C++ sample, which uses the SDK directly with no wrapper. The review approved seven things in it:

- All 80+ delegate callbacks were implemented, in ZoomSDKManager.cpp.
- SDK pointers were null-checked consistently throughout.
- All SDK calls had try/catch blocks.
- Teardown ran in the order leave → removeListener → cleanup → destroy.
- The Canvas API, in which the SDK renders the video itself, was used through `startVideoCanvasPreview` and `subscribeWithView`.
- Device enumeration went through the proper SDK interfaces.
- `WideCharToMultiByte` was used correctly for UTF-8 string conversion.

These passes do not remove the condition on the verdict: the Win32 sample still carried its 4 minor issues when it was reviewed.